**Comparison: two ways to deliver the Claude for Healthcare skills**

Anthropic's GitHub repository anthropics/healthcare, titled Claude for Healthcare, describes two settings in which its skills can run. One is available to install, and the other is only a reserved directory.

| | Plugin | `managed-agents/` directory |
|---|---|---|
| Form | One plugin for healthcare work, with hosted MCP servers connected | Planned `agent.yaml` templates |
| Where the skills run | An interactive Claude Code session | Behind a customer's workflow engine |
| Target | Claude Code | The Managed Agents API (`/v1/agents`) |
| Status | Installable | Placeholder with no templates |

The plugin bundles skills for payer, provider, pharma, and general engineering work. A skill here is a packaged capability for one task, such as `icd10-cm`, which extracts billable ICD-10-CM diagnosis codes from a clinical note, or `clinical-trial-protocol`, which generates protocols for medical devices or drugs. Skills load only when relevant, which the repository says keeps the bundle cheap. Two commands install it:

```bash
/plugin marketplace add anthropics/healthcare
/plugin install healthcare@healthcare
```

The `managed-agents/` directory is meant for a different deployment of the same material. Its templates are intended to carry the same skills as the repository's plugins, so the two routes differ in where the skills run and not in which skills they include. With the templates, the skills would sit behind the customer's own workflow engine instead of in an interactive session.

That second route is not yet filled in. The README in `managed-agents/` calls the directory a placeholder and ends with the line "Nothing here yet."